athletedata is a Claude marketplace plugin whose listing describes three kinds of assessment beyond individual workouts. Claude can compare sleep, HRV (heart rate variability), resting heart rate and readiness against the user's own baseline. It can show how training time splits across easy and hard. It can also assess whether a marathon, half or Ironman goal is realistic in the time the user has.